**Using more than your calculated share in Claude Code**

A developer can briefly draw more tokens per minute than the per-person figure suggests, provided colleagues aren't actively using Claude Code at that time. This works because a Claude Console (API) organization's rate limits cover the whole organization instead of each individual. Larger organizations also tend to have fewer people using Claude Code concurrently, so the suggested allowance per person goes down as headcount goes up. That shrinking allowance is the recommended TPM (tokens per minute) per user, a number for sizing the shared limit.